`C:\Program Files\ClaudeCode` became the preferred location for Claude Code managed settings on Windows in version 2.0.58, released December 3, 2025, provided that the folder exists. The release also carried a warning about the other Windows location, `C:\ProgramData\ClaudeCode`: support for it would be removed in a future version.